# Handoff memo: Inference hooks trial configuration

**To:** the incoming Owner of our Claude Enterprise organization
**About:** why the Inference hooks settings look the way they do

You'll see a **Shadow mode — not blocking** badge on the Inference hooks settings page. That's intentional. We set **Mode** to **Shadow mode** under **Failure handling** and then turned on **Enforce verdicts**, which is what starts prompts flowing to our AI security server, the endpoint that returns allow or deny verdicts.

In this state the server judges live traffic just as it would under enforcement, yet requests reach the model whether it denies them or is unreachable. We're using the period to tune our policy on real requests. There's no shadow mode for files alone, so prompts and tool calls aren't being blocked either.

**Why the server logs show document text.** **Check files** (beta) is on and **Send file content** is off, so file frames arrive without content. The text comes from prompt frames. **Check prompts and tool calls** is still at its default of on, and a prompt frame can hold text extracted from a file that the server allowed.

**The open decision.** Switching **Check prompts and tool calls** off would stop that extracted text from arriving. The server would then also lose members' prompts, tool calls and text that an app puts in a message, and could check none of them. We've left it on so far. Organizations on a HIPAA-ready Enterprise plan, and a few other organization types, can't turn it off or use the file settings.

**Ending the trial.** Change **Mode** to **Allow the request** or **Block the request**. With enforcement on, verdicts then take effect again.